**A refusal comes back although fallback is configured**

An async tool loop on the Claude Messages API can receive a refusal with server-side fallback turned on. One cause: the request held the wait tool or an async call's running or late result, so fallback models lacking async tool support were passed over, and none remained for that refusal's category. The refusal then stays as the outcome. This filtering belongs to the setting `fallbacks: "default"`, whereas an unsupported model that you list yourself causes a 400 error.